Patrons chat with a public library's assistant, which checks shelf availability through a function in the library's Python service. The developer would like to stop writing the code that executes each lookup and posts the answer back. The session tool runner in the Python SDK for Claude Managed Agents takes over that part. Created with `client.beta.sessions.events.tool_runner(...)` on an `AsyncAnthropic` client, it runs allowed custom tool calls, sends their results and reconnects.

Two jobs stay with the developer. The runner sends no tool confirmations, and it does not show the agent's messages. The library's own event loop therefore runs beside it, displaying `agent.message` text to patrons and answering calls whose `evaluated_permission` is `"ask"` with `user.tool_confirmation`, including `agent.custom_tool_use` calls. The latest SDK is the one to install, since an older runner can run a denied call.